**PR Steward: GitHub access needed for setup**

PR Steward, Claude's feature for pushing fixes to pull requests, needs three kinds of GitHub access during setup, held by the person setting it up or by someone who can help:

* Owner of the GitHub organization, to install the Claude GitHub App and link it to the Claude organization.
* Admin of the repository, to add branch rules. A private repository also needs a paid GitHub plan.
* Push access to each repository being added, from the GitHub account connected to Claude.